**What a compromised remote machine can do through Claude Desktop**

If someone has seized control of a dev box and you connect Claude Desktop to it over SSH, two kinds of exposure follow. While the connection is open, some of Claude's tools on your local computer become usable by that person. They can also act as you in Claude, and disconnecting does not end that. For these reasons, start SSH sessions, where Claude Code runs remotely, only on trusted machines.